Handing a whole module to a second Claude API identity takes a different argument than handing over one resource. With Anthropic's Terraform provider and a block aliased `research`, a lone resource selects it through `provider`. A module selects it through a map named `providers`, written `providers = { anthropic = anthropic.research }` next to `source = "./modules/research"`. For a working layout that even reuses one module twice, look at `managed-agents/multiple-identities` among the examples in the provider's repository.